Where do the expected savings in a Claude API cost review come from before a project has run its own tests? They trace to Anthropic's published runs, which give the direction and rough size of each effect without guaranteeing it. The `/claude-api cost-optimize` workflow relies on two such publications. One is a platform guide, "Optimizing for cost and intelligence". The other executes the entire workflow as a worked example: the cookbook "Cost optimization on the Claude API" (`https://platform.claude.com/cookbook/cost-optimization-cost-optimization`).